`web_search_requests` is the field that reports how many web searches a Claude Messages API response involved. It sits in the `server_tool_use` object, which in turn sits in `usage`:

```json
{
  "usage": {
    "input_tokens": 105,
    "output_tokens": 6039,
    "cache_read_input_tokens": 7123,
    "cache_creation_input_tokens": 7345,
    "server_tool_use": {
      "web_search_requests": 1
    }
  }
}
```

Here one search ran. The neighboring fields `input_tokens`, `output_tokens`, `cache_read_input_tokens` and `cache_creation_input_tokens` give token counts, so the same object describes both the searches and the tokens, which are charged separately.